**Remote Control and subagent streaming in Claude Code**

Remote Control clients gained a live view of subagent work in Claude Code 2.1.251, dated August 28, 2026. When a subagent ran in the foreground, its tool calls and their results were streamed to the client as they happened. The addition covered foreground subagents only. Background subagents, which are the default kind, continued to show nothing beyond their status on Remote Control clients.